Connecting a newly created repository for keyless scans, a platform engineer named Kwame notices that the identity pattern the Claude Console pre-filled has no numbers in it, while the one GitHub reports for his repository does. He is unsure which to keep.

In the workload identity federation rule for the Claude Security Plugin's GitHub Action, **Advanced match options** → **Subject pattern** is set to `<subject>:*`. Here `<subject>` is the repository's OIDC subject, printed by `gh api repos/OWNER/REPO/actions/oidc/customization/sub --jq .sub_claim_prefix`. The Console fills in the form without IDs, `repo:<owner>/<repo>`, and this must be replaced if the repository's form differs, because the wrong form fails the sign-in. Kwame's subject reads `repo:<owner>@<owner-id>/<repo>@<repo-id>`, so he enters that followed by `:*`.

Under **Enable in workspaces**, he selects only the workspace chosen for this job. He leaves the token lifetime at 10 minutes and the scope as it is.